Before adding JWT-based authentication to a Claude Tag Bundle, gather four values. You need an RSA private key in PEM format with no encryption, an HTTPS exchange URL free of any IP address, username, query, or fragment, and the text for the `iss` and `aud` claims of the JSON Web Token (JWT). In the beta Claude Tag API (Claude Enterprise organizations only), they go in `auth` as the secret `private_key`, then `token_endpoint`, `issuer` and `audience`, with `type` set to `oauth2_jwt_bearer`.